**"Esc+" in iTerm2 and `macOptionIsMeta` in VS Code**

"Esc+" is the iTerm2 value that enables Claude Code's Option-key shortcuts on macOS. Open Settings → Profiles → Keys → General and choose it for both Left Option key and Right Option key. `terminal.integrated.macOptionIsMeta` does the equivalent job for VS Code's terminal. Add this line to your VS Code settings:

```json
"terminal.integrated.macOptionIsMeta": true
```

These changes make shortcuts such as Option+Enter for a newline and Option+P for switching models work.